The bookkeeping agent at an accounting firm adds tools only when they become relevant. When a slow ledger reconciliation first starts, the developer's code attaches the async tools wait tool to that turn's request, and the Claude Messages API answers with a 400.

The conversation runs on a message thread (beta, header `message-threads-2026-08-12` on every request), where the server holds the history for a short time. A thread begins with a create request, `"thread": {"type": "create"}`, carrying the full `messages`, `system` and `tools`. Later turns are continue requests, which carry only new messages. Sending `tools` or `system` on one is a 400, even when the value is `null`.

Adding the wait tool midway through a continue request is therefore impossible. When async tools and a message thread are used together, put the wait tool in `tools` on the create request that opens the thread.